**Does the Sentry connector for Claude expose Seer at all? And I figured docs would be out of scope for it, true?**

Seer is covered by the tool `analyze_issue_with_seer`, which analyzes an issue with Seer. The connector's Claude marketplace listing says the connector can trigger a Seer Issue Fix run to generate root cause analysis and retrieve solutions. Documentation is not out of scope, though: the connector lists two tools for it, `search_docs` and `get_doc`. All three belong to the 20 tools named in the listing.